An emoji reaction flagging a mis-routed delivery can become a merged change to that delivery's routing rules within the week at Docketly, ABC Legal's sister company. Only one step along the way is manual, the human review. Agents handle the rest: a weekly verdict goes to Slack, a Harvester agent labels the reactions, a Tuner agent opens a pull request on the YAML ruleset, and a final agent writes the merged, already approved config to the production database. Anthropic's August 2026 story on Claude Managed Agents describes these four agents as the "deliveries-as-code" loop.